**Q: When Newfront tested AI models on benefits questions, what actually set Claude's answers apart?**

Specificity was the main difference, according to Anthropic's Newfront case study. Newfront, an insurance platform, had a test set of twenty difficult customer questions for its benefits chatbot. On those questions, other AI models gave generic responses, while Claude incorporated specific details from individual client plans and gave answers that the case study calls nuanced and accurate. A second difference involved language. The case study says that Claude understood complex insurance terminology and, at the same time, gave explanations that were clear and accessible for employees.